An HR business partner at a retail chain has a strong candidate for a store manager role, no letter written yet, and a hiring manager asking whether to go ahead. He hopes one tool can write the letter and settle the question.

The `/hiring-review` skill in Anthropic's claude-for-legal employment-legal plugin does neither. Its stated limits are that it reviews an offer letter but does not draft it, and that it checks the paperwork but does not make the hire decision.

What it does is examine the offer: the jurisdiction where the person will work, exempt or non-exempt classification, restrictive covenants such as a non-compete, and background check compliance. Its review gives an overall result of "Clear to send", "Changes needed" or "Escalate". For a user configured as a non-lawyer, "Clear to send" requires an explicit yes that an attorney has reviewed the offer. The letter and the hiring choice stay with people.